**Q: Who writes the prompts for all the helper agents in a Claude Managed Agents workflow run? Do they share one conversation?**

The workflow program writes them, and the agents don't share a conversation thread. In Claude Managed Agents (beta), a workflow is a program that an agent writes to run many other agents. Each of those agents works in its own session thread, on a prompt that the program wrote for it. The server creates the threads as the workflow needs them. If a phase runs three agents to read contracts, each of the three has a separate thread and works from the prompt the program gave it.